**The `agent` field on a Managed Agents advisor thread**

On an advisor thread in Claude Managed Agents (beta `managed-agents-2026-04-01`), the `agent` field differs from the usual snapshotted agent. It holds the entry that declared the advisor in the agent's `multiagent` roster:

```
{"type": "advisor", "model": ...}
```

The reason is that no Agent resource backs a platform advisor, the stronger model that the working model consults mid-turn. What you can read from the field is the type, `"advisor"`, and the advisor's model.